With a quarter-end deadline looming, an engineer at a courier cooperative wants to bulk-remove files from the Amazon S3 bucket that its internal Claude tool stopped using two days ago. Rushing would cost data.

On Claude Platform, `slab/` and `media/` should be empty before an Enterprise Frontier Safeguards (EFS, beta) storage destination is deleted, yet most of the emptying happens unaided. Most contents leave a few days after the retention period ends for the last data sent to the bucket. Anything deleted by hand before that point is lost data, and Anthropic issues no warning.

After that point, some objects may still be present. The engineer should delete those without a version ID, then wait at least 3 days after each delete for the lifecycle rules to clear the old versions and delete markers.